Between the last bell and bus duty, a middle school science teacher has roughly ten free minutes. He has reached the end of AI Fluency for pK–12 Educators on Claude Academy and wonders whether he can finish the course now or needs to set aside an evening. The final Course Quiz for that Claude Academy course consists of 8 questions and is listed at about 6 minutes, so it fits in his short break. To pass, he needs a score of 80% or higher, and passing adds a completion badge to his account.